**Why an IDE extension can feed settings into Claude Code**

An administrator may find that an IDE extension or an Agent SDK application is supplying settings to Claude Code on managed machines, even though the goal was only to let Claude Desktop do so. Settings handed over by the launching app are known as parent settings, and the channel that carries them is open to whichever process starts Claude Code. The managed settings key that opens it is `parentSettingsBehavior`, once an administrator sets it to `"merge"`.